**`"oversized_image": "error"` leaves other processing in place**

`"oversized_image": "error"` in an image block's `transformations` field stops Claude from resizing that image, while the rest of image handling continues. Padding still happens and never discards content. Format conversion and orientation correction also run as usual. The hard limits of the Claude Messages API are enforced as separate rejections: 8,000 px on the longest side, and a stricter per-image limit on many-image requests. The setting never gets an image past either one.